**Destroying `anthropic_external_key`**

`anthropic_external_key` manages an encryption key configuration in the Anthropic Terraform provider. `terraform destroy` deletes the configuration only while no workspace uses the key, and archived workspaces count as using it. Attaching the key to a workspace is one-way. To stop managing the key without destroying it, use a Terraform `removed` block that contains this setting:

```hcl
lifecycle { destroy = false }
```